Kwame, a cloud platform engineer, is writing code that reads usage rows and branches on who the usage belongs to. In the Claude platform's beta organization Analytics API, one kind of identity a row's usage can be attributed to is `"federated_actor"`, and he wants to know how many provider cases his federated branch must handle.

There are four. `BetaAnalyticsFederatedActorProvider` is a union, meaning a value is one of several types:

```
BetaAnalyticsFederatedActorProvider =
  BetaAnalyticsFederatedActorAWSProvider
  or BetaAnalyticsFederatedActorAzureProvider
  or BetaAnalyticsFederatedActorGCPProvider
  or BetaAnalyticsFederatedActorOIDCProvider
```

His code therefore needs cases for the AWS, Azure, GCP and OIDC provider types. Handling only the three cloud-named types would miss `BetaAnalyticsFederatedActorOIDCProvider`, the fourth member of the union, so he includes a branch for it too.